**I'm new to Claude's thinking feature and writing a Go service on Claude Sonnet 4.6. Which mode should I pick, and how do I keep costs sensible?**

Pick adaptive thinking. In this mode Claude decides dynamically when to reason and how much, and it is the recommended mode for Claude 4.6+ models on the Claude API. It is the one to use on Fable 5/5.1/5.2, Mythos 5/5.1/5.2, Opus 4.6+ and Sonnet 4.6+, which includes your model.

For the trade-off between cost and quality, combine adaptive thinking with the `effort` parameter. In the Anthropic Go SDK, adaptive mode goes in the `Thinking` field of `MessageNewParams` through the `OfAdaptive` variant of `anthropic.ThinkingConfigParamUnion`. The fixed-budget alternative, `ThinkingConfigParamOfEnabled(budgetTokens)`, is deprecated on Sonnet 4.6.